**Briefing: SDK version and outside help in the Zoom plugin's Windows troubleshooting checklist**

*Document.* "Common Issues & Troubleshooting Checklist" covers the Zoom Windows Meeting SDK and ships in the partner-built Zoom plugin, a Claude plugin hosted in the GitHub repository anthropics/knowledge-work-plugins.

*Fallback sequence.* For developers whose problem remains unsolved, the checklist ends with five steps. They are to check the SDK logs, enable debug output, verify the SDK version, review a working example, and check the Zoom Developer Forums.

*Why the version matters.* The checklist's stated reason for verifying the SDK version is that "Different versions have different requirements". Its closing line identifies its own baseline as Zoom Windows Meeting SDK v6.7.2.26830. Version problems also appear in the checklist's error tables. Code 102011 means that the client version is lower than the minimum required, and code 102012 means that it is higher than the maximum allowed; the listed solution for both is to download the latest SDK. Among login errors, code 5, `LoginFail_SDKNeedUpdate`, indicates that the SDK version is unsupported.

*Where to go last.* The fifth step points to the Zoom Developer Forums at https://devforum.zoom.us/. The checklist gives the same address for file signing error `105035`, whose root cause it identifies as re-signing or adding new signatures to protected SDK files. Its fix is to skip signing those files during build and deployment, and to visit the forum if the error persists without re-signing.